**Q: We lean heavily on an MCP feature whose deprecation SEP is already Final, and honestly we'd love to see the timeline officially extended, or the feature brought back. Is there any route for that?**

There is, and it is a new SEP (a formal Model Context Protocol proposal). SEP-2596, created 2026-04-17, reserves a further SEP for changes to the outcome the project has committed to. It names three such cases: extending the deprecation window, restoring the feature to Active, and shortening the twelve-month floor because of a security risk. Any contributor can propose an extension or restoration through the SEP process, a Maintainer or Core Maintainer sponsors it, and the Core Maintainers approve it, subject to Lead Maintainer veto. A removal that goes ahead as already decided needs no second SEP.